**Does the MCP Inspector have a GUI, or is it terminal only?**

It has a graphical interface, and that's what you get by default. The MCP Inspector's web client is its richest surface: a single-page app in your browser, backed by a small Node server. That Node server, not the browser page, owns the actual MCP connections to the servers you inspect. Because web is the default mode, you don't need any mode flag to reach it:

```bash
npx @modelcontextprotocol/inspector
```

Running that command with nothing after it brings up the web client.